A florist's ordering chat was set up so the server would remember each conversation, but the developer turned the option on for the opening request only, treating it like a login. Message threads on the Claude Messages API don't work that way. The feature is in beta, and every threaded request needs two things: the beta name and a `thread` field. That holds for the create request that opens a thread and for each continue request after it.

With the Python SDK's ordinary `create` call, the name goes in `betas`:

```python
reply = client.beta.messages.create(
    model="claude-opus-5-6", max_tokens=16000,
    messages=new_messages,
    thread={"type": "continue", "previous_message_id": previous_id},
    betas=["message-threads-2026-08-12"],
)
```

The opening call, with the same model and limit, passes `thread={"type": "create"}` and the identical `betas` list. When the developer tests with cURL, the value travels in a header instead: `anthropic-beta: message-threads-2026-08-12`.